**Q: Before wrapping up the group sessions in my Zoom web app, I'd like to send out a heads-up and then shut the rooms down. Which calls handle that?**

Two Zoom Web SDK methods do this, both shown in the Breakout Rooms reference of the Zoom plugin for Claude. `ZoomMtg.BreakoutRoom.broadcast` sends a broadcast message, with its text passed in the `message` parameter. `ZoomMtg.BreakoutRoom.closeBreakoutRooms` closes the breakout rooms, and the reference's example passes it only the `success` and `error` callbacks.

```javascript
ZoomMtg.BreakoutRoom.broadcast({
  message: 'Please return to the main room in 2 minutes',
  success: (response) => console.log('Broadcast sent:', response),
  error: (error) => console.error('Error:', error)
});

ZoomMtg.BreakoutRoom.closeBreakoutRooms({
  success: (response) => console.log('Rooms closed:', response),
  error: (error) => console.error('Error:', error)
});
```